**Scopes and credentials in Zoom Team Chat integrations**

The anthropics/knowledge-work-plugins repository on GitHub includes a partner-built Zoom plugin, a Claude plugin for planning, building, and debugging Zoom integrations. One of its skills, team-chat, carries a short reference file on scopes, found at `partner-built/zoom-plugin/skills/team-chat/references/scopes.md`. A scope is a named permission that an app asks a user to grant, and the file treats two Zoom interfaces separately: the Team Chat API and the Chatbot API.

For the Team Chat API, the reference names two scopes:

```
chat_message:write
chat_channel:read
```

It presents these as common scopes, introduced with the words "Common scopes include", so the pair is a sample of what Team Chat apps frequently request and not a complete list.

The Chatbot API is described in different terms. No scope names appear under that heading. According to the reference, the Chatbot feature works with bot credentials, and a typical setup includes two things: enabling the feature and using the bot token.

The file closes with one pitfall that concerns changes made after users have already authorized an app. When a developer adds scopes in Marketplace, users often need to reauthorize before those scopes are granted. Adding `chat_channel:read` to an app's configuration, for instance, is often not the final step, because the app's users may still have to go through authorization again.